A sales representative for a commercial cleaning firm knows exactly what her best customer looks like, but she has no list of such people and no reliable addresses for them. She wants a list she can start from and addresses she can trust.

The component that fits her need is find-leads, part of the Meerko plugin for Claude on the Claude marketplace. According to Meerko's listing, find-leads builds a lead list from the user's ideal customer, and the list comes with verified emails. A lead here is a business contact who might become a customer, since Meerko is described as finding B2B leads and verifying their work emails. The starting point is her ideal customer. To do its work, find-leads uses the Meerko MCP server, as do the plugin's other four components: first-customers, pipeline, triage-replies and write-sequence.